A statistician reviewing a colleague's report sees one number per protein in a column labelled "all three" and wants to know how it was produced before trusting it.

In Binder Gauntlet, the binder design skill in Anthropic's anthropics/life-sciences repository, the screen uses three structure predictors: fast ESMFold2, full ESMFold2 with the target's alignment, and Protenix with the target's alignment. Each program runs five seeds, and the best seed is kept. Interface confidence is measured as ipSAE (Dunbrack, 2025), taking the lower of the two chain directions. "All three" is the mean of the three programs' values. In the PD-L1 back-test in `backtests.md`, the binder side was always folded from its sequence alone, and no similarity filter was applied. So each number averages three best-of-five values.